**Q: Fun bug. Our delivery app has its own `navigate` tool for driving directions. Since we added Claude's browser use tool, URLs sometimes land in the directions code. What did we miss?**

Your router is matching on `name` only. The Claude API's browser toolset (`browser_toolset_20260801`) has a member tool, one of its individual browser operations, that's also called `navigate`, and a custom tool in the same request may share a member's name. Browser calls carry `"toolset_name": "browser"`, so dispatch on the pair (`toolset_name`, `name`). In Python, where `block` is a `tool_use` block:

```python
is_browser_navigate = (block.toolset_name, block.name) == ("browser", "navigate")
```

Send blocks that match to your browser automation and leave the directions handler for your own tool's calls. Echo `toolset_name` on each browser `tool_result` as well.